**Q: After switching to a Claude 5 model, my code that grabs the first content block no longer gets the answer text. I never enabled thinking. What's going on?**

On Claude 5 and later models and on Claude Mythos Preview, thinking is on when a Claude API request omits the `thinking` parameter. A response can therefore begin with `thinking` blocks, and the first block may not be your answer. Select content blocks by their `type` field instead of by position. Also revisit your output limit, because thinking counts against it along with the response text. Leave room for thinking in `max_tokens`, which is named `maxTokens` in the Java and PHP SDKs and `MaxTokens` in the C# and Go SDKs.